**`anthropic-workspace-id` in Update Deployment on Claude Platform on AWS**

`anthropic-workspace-id` is the request header that identifies the workspace in the Claude Platform on AWS example for the beta Managed Agents Update Deployment endpoint, `POST /v1/deployments/{deployment_id}`. Its value comes from the shell variable `$ANTHROPIC_AWS_WORKSPACE_ID`:

```bash
-H "anthropic-workspace-id: $ANTHROPIC_AWS_WORKSPACE_ID"
```

The endpoint lists this header as an optional string. The AWS example includes it, whereas the example for the direct Claude API at `api.anthropic.com` leaves it out.